A Model Context Protocol (MCP) proposal can gain priority for review and still fail to be accepted or miss a given release. That priority comes from inclusion on the roadmap, which Core Maintainers propose in the planning phase of each release cycle. In the same phase they hear from maintainers and Working Groups, dependencies among Working Groups and SDKs are identified, and priorities looking six to twelve months ahead are published. These planning duties are defined in SEP-3398 (Release Cycle Updates), accepted 2026-10-14.